While reading server logs, a site reliability engineer named Kwame spots what looks like a bug. His MCP (Model Context Protocol) server asks to be checked every two seconds during a data export. For calls that come from Claude Code cloud sessions, the checks start at that pace and then thin out. He is about to build an alert that treats long gaps as a lost client.

The slowdown is expected. His server returns MCP tasks, handles polled for status, with `pollIntervalMs` set to 2000. In Claude Code cloud sessions and claude.ai chats, status checks can arrive less often than `pollIntervalMs` requests. Server authors should allow for checks that slow to every 10 seconds once a task is a minute old, and to every 30 seconds after 10 minutes. Kwame's alert has to tolerate gaps of that size.